**Q: We're a shared-services network supporting lots of agencies. Is there a ceiling on how many tenants we can allow for Claude for Government?**

Yes, 64. The `Anthropic-Allowed-Tenant-Ids` header, which your network proxy injects to name the Claude for Government tenants reachable from your network, accepts a comma-separated list of at most 64 tenant IDs. Once the list holds more than 64, the header counts as malformed and the request is rejected with HTTP 400 and the error code `tenant_restriction_header_invalid`. Splitting the IDs over two headers is not a workaround, because a request carrying more than one `Anthropic-Allowed-Tenant-Ids` header gets the same 400 error.